**Q: I've used Insight Timer through Claude a few times. How do I narrow the results, or get more from a teacher I liked?**

According to the Insight Timer listing in the Claude marketplace, you can refine results by duration, language, or voice. A follow-up might ask for a shorter session, a track in another language, or a different voice. The listing also says you can find a teacher you love and hear more from them, so asking Claude for more from that teacher is a supported request. When a result already suits you and you want similar ones, the listing offers the simplest route: ask for "more like this."